A null `amount` must be read in light of the endpoint that returned it. In the Claude Enterprise Spend Limits API, a member's effective row uses `null` for unlimited and `"0"` for a member who cannot use Claude beyond the plan's included usage. A configured row from `GET /v1/organizations/spend_limits/{id}` says less: `null` there only means that no numeric spend limit is set. The effective row is the one that separates unlimited from included-usage-only.